Who may see a matter's files, why it needs tighter handling, and whether reading across matters is permissible even when cross-matter context is globally on: these points go in the "Notes on confidentiality" section of `matter.md` when a matter is rated heightened or clean-team. Those are two of the three levels, the third being standard, and a heightened rating calls for extra care in cross-matter settings. The levels and the template come from the `matter-workspace` skill in the litigation-legal plugin of Anthropic's claude-for-legal repository.